Claude for Legal's list of wanted connectors, in CONNECTORS.md, extends across several practice areas. Thomson Reuters (CoCounsel, Practical Law, Westlaw) is wanted for research and drafting in every plugin. SS&C Intralinks / Datasite would provide VDR (virtual data room) access for `corporate-legal` diligence. Relativity / Everlaw beyond read access would support eDiscovery workflow in `litigation-legal`, and state bar CLE (continuing legal education) trackers would serve `law-student` bar prep. Court e-filing systems (PACER write, state e-filing) are wanted too, with a hard irreversibility gate.